**The advisor thread shows as terminated. Is it gone, or did something fail?**

That status is the normal end of a finished consultation. In Claude Managed Agents (beta header `managed-agents-2026-04-01`), each time the working model consults its advisor (the more capable model named in its `multiagent` roster), the platform starts a fresh thread that terminates itself once it has delivered the advice. A completed consultation therefore has `status` set to `terminated`.

The thread isn't deleted. You can still fetch it later, for example to read its usage. With the Python SDK:

```python
BETAS = ["managed-agents-2026-04-01"]
thread = client.beta.sessions.threads.retrieve(thread_id, session_id=session.id, betas=BETAS)
print(thread.status)  # terminated
```